**Available versus connected in the corporate-legal plugin**

The cold-start-interview skill of Anthropic's corporate-legal plugin (anthropics/claude-for-legal) separates two states for a connector, meaning an integration such as Box or Slack that Claude reaches through MCP tools. One that is listed in `.mcp.json` is merely available. One that actually responds is connected. Claude is told to test where it can by calling a simple MCP tool, such as a list or a search, and to report ✓ only on a successful response, never on configuration alone. The skill's reason is that confusing the two states "destroys trust."